Developers who skip the Anthropic SDK and hand-write cURL requests still need Google Cloud credentials for Claude Models on Google Cloud (Google managed). One way to get a token is through the gcloud CLI. Because the token comes from the CLI's own login, signing in happens first, with either `gcloud init` or `gcloud auth login`, and the token is then printed by `gcloud auth print-access-token`:

```bash
gcloud init
gcloud auth print-access-token
```